**Q: Zoom MCP, fetching one meeting's assets. Inputs and permissions?**

Use the tool `get_meeting_assets` on Zoom's main MCP (Model Context Protocol) server. The tool catalog in the Zoom plugin's `zoom-mcp` skill lists one key parameter for it, `meetingId`, and marks that parameter as required. The OAuth token must carry the scope `meeting:read:assets`, which the skill describes as "View a meeting's assets".

```text
get_meeting_assets  meetingId: "MEETING_ID_OR_UUID"
```

The placeholder shows that the value is the meeting's ID or UUID. This scope belongs to the MCP-specific granular set, which the skill says is not the same as Zoom's older broad REST scopes.